**Plan recommendation for Claude for Financial Advisors**

Claude for Financial Advisors, Anthropic's plugin of advisor skills and connectors, comes with a plan recommendation for one group of users. Anthropic recommends Enterprise plans for registered investment advisers. The reason it gives is the audit logs, which support recordkeeping. Anthropic words this as a recommendation, and it appears in the same changelog entry that announced the plugin's availability.